**Giving agent sessions titles and tags**

Session IDs such as `5b3f2c1a-8d4e-4f6b-9a7c-2e1d0f9b8a6c` say nothing about what a conversation covered, so an app may want human-readable titles or a tag-based organization. The Claude Agent SDK supports this with functions that look up and change single sessions. In TypeScript they are `renameSession()`, `tagSession()` and the lookup function `getSessionInfo()`; in Python, the matching names are `rename_session()`, `tag_session()` and `get_session_info()`.